**Two kinds of money, compared: measuring budget and cost limit**

Dollar figures enter a measured latency search on a Claude API workload twice. The search tests many speed levers against an eval, which costs money to run, and some levers make each task more expensive afterwards. The report keeps the two apart.

| | Budget for measuring | Cost limit per task |
|---|---|---|
| What it caps | Dollars and time spent on the search | What one task may cost |
| Reason given when it blocks a lever | out of budget | above your cost limit |
| Figures the report shows | Amount approved and amount spent | The lever's price |
| Where they appear | The section "the rules written beforehand" | The lever's entry in the options table |

The options table holds one row per lever, and a lever that was never run has the status "not tried" with a reason. Eight reasons exist. The two above concern money, and the other six are: doesn't apply here, not available, already in the baseline, not asked for, small expected gain, and needs an eval.

One detail applies only to the cost limit. A user may name a limit, or the search may fall back on the default. In the second case, an entry reading "above your cost limit" gives the price and adds that no extra cost was agreed, because the user never chose that ceiling.

On the budget side, the approved and spent amounts sit next to the decision rules that were written down beforehand. A user who approved a generous measuring budget has not thereby set a cost limit per task, so a paid lever can be listed as above the limit while budget remains unspent.